**Replace or merge: role policies on the Claude apps gateway**

A role policy that sets one variable in `env` keeps the organization's other variables, because `env`, `modelOverrides`, and `skillOverrides` are record-typed keys that shallow-merge. A role policy that sets `availableModels` or `permissions.allow` behaves differently: its allow-list takes the place of the organization's list entirely. Keys the role omits are inherited as they are, which keeps per-role entries short. The organization default in all these cases is the `match: {}` catch-all, the base layer of the Claude apps gateway's managed policies in `gateway.yaml`.